Simplifying the schema is what a developer should do when the Claude API cannot compile a structured outputs request because of its complexity. The advice is identical whichever way the failure shows up. One form is compilation hitting the timeout of 180 seconds. The other is a 400 response, sent when the schemas' combined complexity goes past what can be efficiently compiled, with the message `Schema is too complex for compilation.` Certain limits differ for Claude 5.5 and earlier models.